**My Claude apps gateway starts fine with `http://localhost:4318` as a telemetry destination, but every export fails with `ECONNREFUSED_SSRF`. What gives?**

The gateway's SSRF (server-side request forgery) guard is blocking the loopback address. URLs under `telemetry.forward_to` must use `https://`, with a single exception for a collector on the gateway's own loopback interface, and that exception needs `CLAUDE_GATEWAY_ALLOW_LOOPBACK=1` in the gateway's environment.

Without the variable, the failure depends on how you wrote the address:

* `http://localhost:<port>` passes config validation, so the gateway boots, but the guard blocks every export with `ECONNREFUSED_SSRF`.
* `http://127.0.0.1:<port>` or `http://[::1]:<port>` stops the gateway from booting at all.

Set `CLAUDE_GATEWAY_ALLOW_LOOPBACK=1` in the environment of the Claude apps gateway process and start it again. Plain `http://` isn't accepted for any other host.